One client of a small design studio pays like clockwork, while another pays anywhere from a week to two months after invoicing. The studio's founder wants a forecast that treats them differently.

The cash-flow-snapshot skill in Anthropic's Small Business plugin calculates two figures for each accounts receivable customer, or for each income source in a CSV. Mean payment lag is the average number of days from the invoice or transaction date to receipt. Payment variance is the standard deviation of that lag across the last 6–12 payments. The variance sets the width of the confidence band, the low-to-high range around the expected net cash figure, while the mean lag adjusts when each receivable is expected to arrive. The erratic client therefore shows a higher variance than the punctual one.